**Troubleshooting: members don't get the plugin you expect (Plugins API, Claude Enterprise)**

**Symptom: the version is served, but no member has the plugin.**
Choosing a served version and granting access are different actions. Access comes from the installation setting. Plugins created through the Plugins API inherit that setting from their marketplace's default, which reads `not_available` unless someone has set one. For a limited start, get a group's `rbac_group_` ID from `GET /v1/organizations/rbac_groups` and post a setting such as `auto_install` to `POST /v1/organizations/plugins/{plugin_id}/installation_settings/{target}`, where `{target}` is that ID. As long as the organization-wide value remains `not_available`, the plugin reaches that group alone.

**Symptom: the plugin is `required` for the organization, yet the former pilot group is still on `available`.**
The group's own setting is still in place. For a group's members, that setting replaces the organization-wide value. Remove it with `DELETE /v1/organizations/plugins/{plugin_id}/installation_settings/{target}`, passing the group ID, and the group follows the organization again.

**Symptom: the plugin no longer follows its marketplace default.**
Check whether someone gave the plugin an organization-wide value. Doing so ends inheritance from the marketplace default. Removing the organization-wide setting puts the plugin back on that default.

**Symptom: a key can look up groups but cannot change the plugin's settings.**
Group lookup relies on `read:rbac_groups`, while setting changes rely on `write:plugins`, which is limited to the organization where the key was created. With several linked organizations, check where the key came from. Either make one key holding both scopes in the plugin's organization, or do the writes with a second key created there.